Working alone on a booking app, Maribel asks Claude Code to build a settings page from her mockup. She receives a tidy layout with nothing wired up and no handling for errors, though she had pictured a finished screen.

In Claude Code, Claude tends to read a request conservatively and build the smallest thing that satisfies it, because it can't see how much the person was hoping for. The phrase `be ambitious` helps here. It tells Claude about scope, which only Maribel knows, and it isn't an instruction about how hard to think. She follows it with the parts she wants included:

```text
build the settings page from the mockup. be ambitious: empty and error states, the save flow wired up, keyboard navigation, not just the layout
```

She uses this wording whenever she wants the fuller version, with edge cases handled and the natural follow-on work included.